**On our long report-writing eval cases, the Claude API responses just end early and get graded wrong. I assumed the model decided it was done. Should I be rewriting the prompt?**

Rule out truncation first, because it is easy to misread as the model choosing to stop. Take the longest prompt in your case set and the longest plausible correct answer, and compare them against the configured context window and `max_tokens`. The limits shouldn't clip any case, so a full-length correct report has to fit. Fix the reporting as well: a response that was cut off must surface as `status: truncated`, not as a wrong answer. With that status recorded, you can see which early endings came from a limit.